**Change request: route all leases through the long-document function in a multi-language Claude API codebase**

**Proposal.** Replace single-request summaries with meta-summarization, in which chunks of a document are summarized separately and Claude merges the results.

**Call sites.** Our services follow the naming in Anthropic's legal summarization example.

| Language | Current call | Proposed call |
| --- | --- | --- |
| C# | `SummarizeDocument()` | `SummarizeLongDocument()` |
| PHP | `$summarizeDocument()` | `$summarizeLongDocument()` |
| Java, Go, TypeScript | `summarizeDocument()` | `summarizeLongDocument()` |
| Python | `summarize_document()` | `summarize_long_document()` |

**Mandatory scope.** Documents that exceed Claude's context window, and sets of related documents summarized together, must switch. The technique is essential there.

**Discretionary scope.** For a lease that fits whole, chunking is not strictly necessary. The argument for it is that this advanced strategy, which goes past standard prompt engineering, often captures important details that one pass missed.

**Acceptance measures.** Each one compares output with reference summaries.

- *ROUGE* measures overlap with the expert-created reference and concentrates on recall. It is the primary measure here, since the claimed benefit is better content coverage.
- *BLEU* measures the precision of n-gram matches (shared word sequences). It originated in machine translation and adapts to summarization. We watch it to learn whether merged summaries still use phrases and terminology like the reference's.
- *Contextual embedding similarity* represents both summaries as vectors and scores their likeness, often with cosine similarity. A higher score indicates that meaning and context carried over even where the wording differs.

**Decision rule.** Approve the mandatory scope now. Approve the discretionary scope if ROUGE improves and embedding similarity does not fall. If BLEU alone drops, inspect the terminology before deciding.